**Q: When did memory tools land in the Anthropic Java SDK? Same release as the thinking display setting going GA?**

No, they came in two consecutive releases, ten days apart. The Anthropic Java SDK added client support for memory tools in version 2.16.0, released on 2026-03-06. The thinking display setting followed in version 2.17.0 on 2026-03-16, the release that reflected its move to general availability (GA). A project that needs only memory tools can start from 2.16.0. A project that also wants the generally available thinking display setting needs 2.17.0, which is the first version that carries both changes.